# Five mistaken beliefs about progress updates

Progress updates are short notes that supported models, such as Claude Fable 5.2 and Claude Opus 5.6, write between tool calls. An app reveals them with the beta setting `thinking.display: "updates"` and the beta `thinking-display-updates-2026-08-18`.

**"The notes are for the interface, so the loop can discard them."** Append the entire response to `messages`, exactly as for any other thinking block. People see a summary, while the block carries the full note back to the model on the next request.

**"Notes that nobody sees are free."** They are billed as output tokens at full length in both cases, shown or hidden.

**"Managed Agents has the same switch."** It does not. An agent lacks a `thinking` field and therefore lacks a display setting. The setting belongs to the Messages API alone, and session events are the way to follow a Managed Agent's progress.

**"If the system prompt didn't work, nothing will."** A turn can stay quiet even after the system prompt asks for updates. The next step is for the app to count the tool-calling steps that pass in silence and then send a turn-scoped system message, meaning one that applies to that turn, asking the model for an update.

**"An update always has a tool call after it."** An update normally sits right before the call that it introduces. A response that is cut off, however, can end with a progress update stating that it was interrupted, so code that reads the content blocks has to allow for that ending.